**Q: Has any company said how Claude Sonnet 5.5 handles serious engineering review, or is that work only for the bigger models?**

Epic has, in a testimonial on Anthropic's Claude Platform page. It said that in its early testing, Claude Sonnet 5.5 "cleared the same quality bar you'd expect from a higher-tier model." Epic named two pieces of work on which the model held up: a system design audit and a data-flow review. The judgment is Epic's own and describes early testing. Anthropic's Claude Platform page describes Sonnet 5.5 as a high-performance model for coding and agents, listed alongside Fable 5.1, Opus 5.5 and Haiku 5.5.